**Creating a Skill Version in the Claude API**

A skill in the Claude API can have more than one version. The Create Skill Version endpoint adds a new version to a skill that already exists, built from files that the caller uploads. Its method and path are `POST /v1/skills/{skill_id}/versions`.

The path has one parameter. `skill_id` is a string that uniquely identifies the skill receiving the version, and it looks like `skill_01JAbcdefghijklmnopqrstuvw`. The format and length of these IDs may change over time, so that example shows one possible value and not a fixed pattern.

The request body is `multipart/form-data` rather than JSON. Its parameter is `files[]`, an array of files. Two rules govern the upload: every file has to sit in the same top-level directory, and a SKILL.md file has to be present at the root of that directory.

A successful call returns a `SkillVersion` object with six fields:

```json
{
  "id": "id",
  "created_at": "2024-10-30T23:58:27.427722Z",
  "description": "description",
  "name": "name",
  "skill_id": "skill_01JAbcdefghijklmnopqrstuvw",
  "type": "skill_version"
}
```

The `type` field names the object type and is always `"skill_version"`. The `created_at` field is an ISO 8601 timestamp of when the skill was created. The fields `description`, `name` and `skill_id` complete the object.

Two identifiers appear in the response, and they do different jobs. While `skill_id` refers to the skill, `id` is the unique identifier of this particular Skill Version. That `id` is the value that addresses the version in paths, and it is also the value that pins the version in references.